**Decision guide: getting payee detail out of QuickBooks**

The year-end mode of tax-season-organizer, a skill in Anthropic's small-business plugin, builds a 1099 list of contractor payments. With QuickBooks connected, its Connector Query Guide has Claude pull every bill payment and check to vendors for the full tax year, January 1 to December 31. What happens next depends on the response.

**Individual payee records come back.** The live QuickBooks MCP connector is tried first. If its records include name, amount and account category, Claude is told to use them directly.

**Only category totals come back.** A response such as "Contract labor: USD 7,500" with no payee breakdown means the connector does not support vendor-level queries on that account. The skill asks the user to export a Transaction List by Vendor report (QuickBooks → Reports → Expenses → Transaction List by Vendor, filtered to the tax year) and upload the CSV. It then maps five columns: payee name, amount, date, payment method and EIN/SSN status. Aggregation and threshold logic are the same from there, whichever route supplied the data. Should the connector later expose vendor payment records directly, the first attempt succeeds and the CSV step is skipped without any skill change.

**Vendors are tagged or categorized.** The filter selects vendors typed "1099 eligible", or those categorized as consulting, contract labor, subcontractor, freelance, design, legal, accounting, marketing or staffing. Each record captures the name (legal name if available), EIN/SSN as the sign of a W-9 on file, total payments, payment dates and amounts, and the vendor type or eligibility flag.

**The tag finds few or no vendors.** Many QuickBooks users do not tag vendors as 1099-eligible, the guide notes. Claude then pulls all vendors with significant payment totals, leaves classification to the user or accountant, and notes this in the output.